An identity specialist at a bank is connecting Claude Desktop to the company's inference gateway. The bank's identity provider restricts each access token to a particular audience, and she needs the app to state which resource it wants a token for, both at first sign-in and later when the token is renewed.

The setting for this is `inferenceGatewayOidc.resource`. Claude Desktop v1.30096.1 (2026-08-13) added it for third-party (3P) deployments as an optional subfield of `inferenceGatewayOidc`. When set, it sends an RFC 8707 resource indicator on gateway sign-in and on token refresh. It was introduced for identity providers that audience-restrict access tokens, which is her case.

She fills in the `resource` subfield in the deployment's configuration and makes sure that devices run 1.30096.1 or later. Because the subfield is optional, existing configurations don't have to include it.